Sizing a prompt by word count gives different answers across Claude generations. A 600k-word archive is under the approximately 750k words that 1M tokens held on earlier models, but over the roughly 555k words (2.5M Unicode characters) that 1M tokens holds on the tokenizer introduced with Claude Opus 4.7. The lower figure is the one to use for Claude Opus 4.8, which has a 1M-token context window, accepts text and images, and outputs text.